Agent credentials should be verified before any co-browsing token is issued, according to the security advice in the Zoom plugin's Zoom Cobrowse customer support guide (anthropics/knowledge-work-plugins). Two conditions cause rejection in its example: the agent is not found in the database, or the agent's `cobrowseEnabled` flag is not set. Either case raises the error "Agent not authorized for cobrowse" from the function `validateAgent(agentId)`.

```javascript
const agent = await database.agents.findOne({ id: agentId });

if (!agent || !agent.cobrowseEnabled) {
  throw new Error("Agent not authorized for cobrowse");
}
```